On Monday a junior associate asked a research question and was pulled into a deposition before reading the answer. On Wednesday the supervising partner wants the write-up and has thought of a related point. The associate worries that everything must be started again.

Because he used the CoCounsel Legal plugin for Claude, no restart is needed. The plugin, which brings Westlaw Deep Research to CoCounsel Legal subscribers, lets a user return to a completed research conversation and retrieve the report later. It also takes follow-up questions in the same conversation without restarting the research.

He goes back to the completed conversation and asks for the full report, in the style of the plugin's own example: "I asked you to research California non-competes earlier. Can you now retrieve the full report?" He can then put the partner's new question in that same conversation.